Somewhere in a subtitle-translation service, a former colleague built networking objects by hand and passed them along to the Claude client. The current owner cannot remember which modules do this and needs to find out before upgrading the `anthropic` Python SDK from 0.x to 1.x.

Two searches produce the candidates:

```bash
rg -n -F "import httpx" src/
rg -n -F "from httpx" src/
```

These lines mark modules that may hand `httpx` objects to the SDK. They matter because 1.x replaced `httpx` with `httpx2`, its API-compatible, maintained fork, which has the same classes and the same behaviour. The switch applies only where objects cross into the SDK, so a module that uses `httpx` to call some other service stays unchanged. If project code ends up importing `httpx2` directly, it is declared as a dependency with `httpx2>=2.0`.